**Since an update, Claude keeps asking to save my deck during a task. It used to ask once. Is this a bug?**

It's expected. In a task in **Manual** mode in Claude Desktop on third-party (3P) 19.56994.0 or later, Claude asks before it creates a design or deck and before the task first saves each one. After the first save, it can make small changes without asking. Version 20.24353.0 or later also asks each later time Claude saves files to one, until you choose **Allow for this task**.

Claude still asks before some changes, such as uploading an image or a font. It also asks before adding a file directly from one of your folders, unless your **Allow for this task** choice covers that file.